How should a coworking space's backend know whether a room booking requested by its Claude agent may go ahead? Its developer keeps a hand-written list of "safe" function names. Claude Managed Agents already puts the answer on the call. For custom tools, which the application runs itself, the `agent.custom_tool_use` event has an `evaluated_permission` field.

A value of `allow` means the backend may run the tool and send a `user.custom_tool_result`. A value of `ask` means it must first send a `user.tool_confirmation`, and it runs the tool only if that answer was an approval. A denied call is not run and gets no result.

On Amazon Bedrock and on a self-hosted Claude Managed Agents server, the field is absent unless at least one of the agent's custom tools sets `permission_policy`. If the booking agent runs on either, set a policy on at least one tool.